**Two easy mistakes when testing whether an attestation counts**

One faulty test of a Claude Compliance API Security posture attestation rejects the three known lapsed states (`review_due`, `setting_changed`, `check_passing`) and accepts the rest, so an unknown value slips through although it must be read as not in effect. Another accepts `in_force` alone and wrongly drops manual-control attestations whose state is `null`, a value equivalent to `in_force` that never appears on other kinds of control. The correct test reads the attestation's `state` field and accepts exactly `in_force` and `null`.